**`connector_requires_setup` (HTTP 400)**

`connector_requires_setup` is an HTTP 400 error code from the Admin API's Approve Connector Request endpoint. It signals that enabling the directory connector needs input that only claude.ai's settings can take, so the API cannot enable it. The error's `details.setup` says which input is needed. An owner who enables the connector in claude.ai approves the Connector Request, the object that collects the members' requests for that connector. The endpoint belongs to the Connectors API, a beta for Claude Enterprise organizations that is unavailable to Claude Console organizations and to organizations with HIPAA readiness enabled.